# Who Does What When a Cloud Account Is Linked to Anthropic

Several parties take part in linking an AWS account, Google Cloud project, or Azure subscription to an Anthropic organization. The link proves that the organization administers the account, so its approved Anthropic programs can apply there. This table assigns each task.

| Task | Who handles it |
| --- | --- |
| Enter the account's ID in the Verification Portal, where organizations request Anthropic's programs | Your organization |
| Run the short setup in the cloud | An admin of that account |
| Check the result of the setup | The Verification Portal |
| Turn on Cyber Verification Program access levels after approval | Your organization |
| Link your Foundry organization when your customers use Claude through your product on Claude in Microsoft Foundry | Your Anthropic account team |
| Explain how to start zero data retention (ZDR) on Amazon Bedrock for your company's own use | Your Anthropic account team |

The admin's role cannot be handed to someone without administrative rights. The setup counts as evidence of ownership precisely because only an administrator can run it.

Cyber Verification Program access levels are turned on account by account, for linked AWS accounts and Google Cloud projects, under **Access on linked accounts** on the program's portal page. Billing details can be requested first, and changes can take time to arrive.

In the Foundry case above, do not link the Azure subscription yourself. For ZDR or Enterprise Frontier Safeguards (EFS) on Amazon Bedrock, begin the link from AWS. ZDR for end customers on Bedrock has dedicated steps, titled "Set up ZDR for your end customers".